**How an awarded supplier bid reaches a quote in Claude for Manufacturing**

Claude for Manufacturing is a reference-implementation plugin in the GitHub repository anthropics/claude-plugins-official, provided as is and not actively maintained. Two of its skills meet when a customer quote depends on work done by an outside supplier. The `supplier-quote-request` skill ingests and compares supplier bids and records the buyer's decision, while `quote-build` handles the quote.

The link between them depends on what started the sourcing event. When a quote was the trigger, marked as `triggered_by.kind: quote`, the awarded bid is passed to `quote-build` as a *sourced outside-processing line*. The skill's instructions have Claude emit this line next to the selection record and format it in the shape that the cost buildup reads. A selection record is the account of the buyer's decision: who decided, when, which bids were on screen and which suppliers had not responded.

Once `quote-build` has the line, it uses it in two places. The line is cited on the internal sheet, and its lead time goes into the date check.

Two limits apply to the handoff. The first concerns visibility. The name of the supplier and the price it bid remain internal, and the quote that the customer receives shows the finished-part price only.

The second concerns status. A bid becomes a sourced line only when a selection record exists for it, and that record is written only when the buyer states a decision after seeing the comparison, naming a supplier on it. An estimator may still want a bid used while the buyer is undecided. In that case the bid is cited as *a supplier quote, not awarded*.